A startup's only engineer wants Claude to generate the investor spreadsheet. He knows where the prompt and the tools go in a request, but he cannot tell where to say that he wants the spreadsheet-making ability switched on.

That goes in the `container` parameter of the Messages API. The Claude Cookbook notebook "Claude Skills for financial applications" (October 15, 2025) passes Skills as `container={"skills": [...]}`. Each entry is a dict with three keys: `type`, `skill_id` and `version`. For the Excel skill, the values are `anthropic`, `xlsx` and `latest`.

```python
response = client.beta.messages.create(
    model="claude-sonnet-5-5",
    max_tokens=4096,
    container={"skills": [
        {"type": "anthropic", "skill_id": "xlsx", "version": "latest"}
    ]},
    tools=[{"type": "code_execution_20250825", "name": "code_execution"}],
    messages=[{"role": "user", "content": prompt}],
    betas=["code-execution-2025-08-25", "files-api-2025-04-14", "skills-2025-10-02"],
)
```

This example uses the Anthropic Python SDK's beta call. The skill dict belongs in `container`, while `tools` holds the code execution tool.